A `settings` marketplace source defines a Claude Code plugin marketplace inline. Its `plugins` field is the catalog itself, so there is no hosted `marketplace.json` file. Its `name` field has two constraints: it must equal the key that the source is stored under in the `extraKnownMarketplaces` setting, and it can't be one of the reserved marketplace names, such as `claude-plugins-official`. The `claude plugin marketplace add` command doesn't produce this source type.